AnythingMCP is a plugin listed in the Claude marketplace on claude.com. It takes the APIs a business already runs on and turns them into MCP tools, meaning tools that Claude can use, and the user does not have to write a connector to get there. Its listing offers two routes. The first is a catalogue of 180+ ready-made connectors, each added with one click. The second covers other systems: AnythingMCP can turn any REST, SOAP, GraphQL or SQL API into MCP tools.